Scheduled callback flows in Zoom Contact Center need a key that authorizes callback scheduling, and a developer finds it in the Contact Center campaign/flow callback configuration. The Contact Center reference of the Zoom plugin, a Claude plugin in Anthropic's knowledge-work-plugins repository, names the environment variable that holds this key `ZCC_SCHEDULED_CALLBACK_API_KEY` and lists it among the standard `.env` keys.